**Before sending a job to Claude Opus 5, I'd like my service to verify the model's limits itself. Is there an API for that, or do I hardcode them?**

Use the Models API. It lets code query a Claude model's limits and capabilities programmatically, and that includes Claude Opus 5, whose Claude API model ID is `claude-opus-5`. Your service can then base its checks on what the API reports instead of on numbers typed into the codebase. This helps when the model changes, for example in a migration from the legacy Claude Opus 5 to Claude Opus 5.6, the current Opus model: you query the new model's limits and capabilities the same way.